One failed connection test isn't yet a reason to rework the forward proxy of an MCP tunnel in Claude Enterprise. The cause may be temporary, because Anthropic's own deployments can produce a short failure, so the first response is a second run of the tunnel client's `doctor` command. Two failures in a row call for investigation: review the address given for the proxy, review the forward proxy settings, and find the message in the tunnel client errors list. In the output, the symptom is an `auth` line beginning with `FAIL`.